**The `mcp-tunnel-cert-renew` CronJob**

`mcp-tunnel-cert-renew` is the CronJob that a manual server certificate renewal starts from on a Helm install of a Claude Enterprise MCP tunnel, when the setup component issues the certificate. Create a Job named `renew-now` from it, wait up to 120 seconds for completion, read the log, and delete the Job:

```bash
kubectl -n mcp-tunnel create job renew-now --from=cronjob/mcp-tunnel-cert-renew
kubectl -n mcp-tunnel wait --for=condition=complete job/renew-now --timeout=120s
kubectl -n mcp-tunnel logs job/renew-now
kubectl -n mcp-tunnel delete job renew-now
```

Replace `mcp-tunnel` if your install has another name.